The `/claim-chart` skill in the litigation-legal plugin of Anthropic's claude-for-legal repository tells Claude to place the work-product header in the spreadsheet's top row, with a notice alongside it. The notice says the chart derives from documents that may be privileged, confidential or both, that it inherits their status, and that "distribution beyond the privilege circle can waive privilege." It directs readers to store the chart with the matter's privileged files and states that nothing in the chart has been filed or served; it is a draft for attorney review.